**Upgrading from Claude Fable 5.1 to 5.2 on Amazon Bedrock: is SDK fallback still listed?**

*We rely on the middleware that retries refusals and want to bump versions next sprint.*

Not on Amazon Bedrock. Its beta list for client-side fallback on the Messages API has eight models: Claude Fable 5.1, Mythos 5.1, Fable 5, Mythos 5, Opus 5.5, Opus 5, Sonnet 5.5, and Haiku 5.5. Claude Fable 5.2 is absent, along with Claude Mythos 5.2, Opus 5.6, and Sonnet 5.6. All four of those do appear for Amazon Bedrock (bedrock-runtime), which has a separate list. So you can remain on Claude Fable 5.1 with Amazon Bedrock, or use bedrock-runtime, where Claude Fable 5.2 is supported in beta.